Realtors upload photos of empty rooms, and a listing assistant sends them to a virtual staging job that needs several minutes. The assistant calls Claude Opus 5.5 on Amazon Bedrock (bedrock-runtime) through Converse. Its developer wants it to draft the listing text while the staging job runs.

Async tools make that possible: the application answers the staging call with a `tool_result` block whose `status` is `"running"`, declares the wait tool in `tools`, and sends the outcome later. On Amazon Bedrock (bedrock-runtime), two limits apply. Async tools work through InvokeModel only, not Converse, and they are not available in AWS GovCloud.

Claude Opus 5.5 is a supported model on this platform, so the obstacle is the call path. The developer moves these requests from Converse to InvokeModel. For a deployment in AWS GovCloud, switching to InvokeModel would not help.